Andy Fang, co-founder and CTO of DoorDash, set a goal for every engineering manager at the company to try to ship production code themselves. A prototype did not count, he told Boris Cherny in Anthropic's Office Hours interview, because a prototype is pretty easy to ship on a local setup. Managers were to go through "all the hoops at DoorDash" to get something merged in production. Fang said doing so opens their eyes to the capabilities of the models and to what blocks or slows the engineers on their teams.